A bakery owner has a small ordering app that she made with an app builder. She already uses Claude and wonders whether the app can be changed, checked and published from there, so she looks for an entry that ties the two together.

Her app is a Lovable project, and the Claude marketplace lists a Lovable connector with the tagline "Build, iterate, inspect, and deploy Lovable apps". The connector is the Lovable MCP Server, which lets users create, iterate on, inspect, and deploy Lovable projects. Those four activities cover her needs: starting a new project, revising it, examining it and publishing it. The server offers this through 24 named tools, among them `create_project`, `send_message`, `read_file` and `deploy_project`.

To get started, she opens the Lovable listing in the Claude marketplace and selects "Add to Claude", which opens in a new tab.